**Branching on a Claude API refusal versus showing it to a user**

A handler for refused Claude Messages API requests often has two jobs: choosing a code path and putting some text on screen. The response's `stop_details` object has a separate field for each. Program logic belongs on `category`, with a path that tolerates unfamiliar values. Text to show a person comes from `explanation`, which code should never parse. Some refusals fit no named category, and the handler then sees the following pair, which it should treat as the settled result:

```json
{"category": null, "explanation": null}
```